# Code Walkthrough: Receiving Raw Frames from the Zoom Video SDK on Windows

The Raw Data Pipe is the Zoom Video SDK rendering path that hands YUV420 frames to your code. The Zoom plugin in Anthropic's knowledge-work-plugins repository recommends it for custom effects and filters, AI/ML processing, custom recording formats and compositing. It points standard conferencing UIs, gallery grids and simple display to the SDK-rendered Canvas API instead.

Frames reach the app through a delegate, a class derived from `IZoomVideoSDKRawDataPipeDelegate`:

```cpp
class VideoRenderer : public IZoomVideoSDKRawDataPipeDelegate {
public:
    void onRawDataFrameReceived(YUVRawDataI420* data) override {
        if (!data) return;

        int width = data->GetStreamWidth();
        int height = data->GetStreamHeight();

        char* yBuffer = data->GetYBuffer();
        char* uBuffer = data->GetUBuffer();
        char* vBuffer = data->GetVBuffer();

        // Convert YUV420 to RGB, then render to the window
    }

    void onRawDataStatusChanged(RawDataStatus status) override {
        if (status == RawData_On) {
            std::cout << "Video started" << std::endl;
        } else {
            std::cout << "Video stopped" << std::endl;
        }
    }
};

IZoomVideoSDKRawDataPipe* pipe = user->GetVideoPipe();
VideoRenderer* renderer = new VideoRenderer();
pipe->subscribe(ZoomVideoSDKResolution_720P, renderer);

// To stop
pipe->unSubscribe(renderer);
```

The first override, `onRawDataFrameReceived`, delivers each frame as a `YUVRawDataI420` object. The code returns early on a null pointer, reads the dimensions with `GetStreamWidth()` and `GetStreamHeight()`, and fetches the three planes with `GetYBuffer()`, `GetUBuffer()` and `GetVBuffer()`. What follows is the app's job: it converts YUV to RGB and draws the result with GDI, DirectX, OpenGL or a similar tool.

The second override, `onRawDataStatusChanged`, receives a `RawDataStatus`. A value of `RawData_On` signals that video has started, and the plugin's example treats any other value as stopped.

Below the class, `GetVideoPipe()` returns the user's `IZoomVideoSDKRawDataPipe*`. `subscribe` takes a resolution and the delegate, and `unSubscribe` with the same delegate ends delivery.